**Claude 4.7 and later: no support for a thinking budget request**

Claude 4.7 and later models, Claude Opus 5.6 among them, refuse extended thinking on the Claude API. Extended thinking is the mode requested with `thinking.type` set to `"enabled"`, and on these models that value produces a 400 error. The accepted replacement is adaptive thinking: remove `budget_tokens`, change the type, and express depth through `output_config.effort`. In the Anthropic Python SDK, the new arguments to `client.messages.create` look like this:

```python
thinking={"type": "adaptive"},
output_config={"effort": "high"},
```

The value `"high"` is an example, and the right level comes from your own evaluations.